A site reliability engineer reuses the public-facing Ingress template from his team's web apps to expose Claude apps gateway on GKE. The gateway is the service that signs Claude Code users in and forwards their model requests. Developers then find that `/login` refuses the address.

His template created an external GKE Ingress of class `gce`. That class provisions a public forwarding-rule address, and the `/login` private-network check rejects it. The fix on GKE is an internal Ingress of class `gce-internal`.

On Google Cloud the HTTPS front end is always something the deployer supplies. Had he chosen Cloud Run, the equivalent would be an internal Application Load Balancer in front of the service. The Google Cloud example deployment configures the gateway to sit behind that load balancer but doesn't create it, so he would build it himself.